**Auditing a support desk before adding slow tools**

A furniture-repair company's support desk runs on the Claude Messages API. It swaps tools in and out during a chat, uses message threads, and relies on server-side fallback. The developer wants slow parts-availability checks to run as async tools, and a colleague asks whether inference hooks could be added as well.

Each feature has its own status with async tools:

* **Mid-conversation tool changes** are supported, with rules for a tool that is added or withdrawn.
* **Message threads** are supported with limits. A thread is short-lived, so a request carrying a late result can return a 404 error with the code `thread_not_found`.
* **Server-side fallback** is supported with limits.
* **Inference hooks** are available only to Claude Enterprise organizations.

The developer should plan recovery for the thread error by replaying the conversation in a new create request that includes the result.